# Schedule it, save it, or link it: a Claude Tag decision guide for marketing teams

A marketing team that uses Claude Tag (`@Claude` in Slack) often notices that it keeps typing the same thing. There are three ways to stop, and the right one depends on what is being repeated.

| What repeats | What to do | What it needs |
| :- | :- | :- |
| A request for the same campaign numbers each week | Schedule a digest | A data warehouse connection |
| A short tone or terminology instruction | Save it to channel memory | No connection |
| A full style guide | Link or store the document | A link in the channel, or a connected tool Claude can read |

**Choose a scheduled digest when the question recurs on a calendar.** A team that opens every week by checking campaign metrics can send one message to `@Claude` and get a recurring report in the channel. The report depends on queries, so the channel has to be connected to a warehouse such as Snowflake or BigQuery.

**Choose channel memory when the instruction is a rule for writing.** Channel memory holds saved entries that apply across everyone's threads in a channel. Claude follows the tone and terminology rules kept there, so once "headlines use sentence case" is saved, each subsequent draft in that channel is subject to it. Slack content alone is enough for this.

**Choose a linked document when the guidance is a whole style guide.** Re-describing the guide's contents in memory is the wrong move, because long entries crowd out the other things a channel has saved. Link the document in the Slack channel instead, or keep it in a connected tool that Claude can read. Knowledge and docs connections include Google Drive, Notion, and Confluence.